**What label goes on someone else's work submitted to Claude for Legal?**

The wording comes from section 7 (Third-Party Work) of the Individual Contributor License Agreement v2.2 for Anthropic's Claude for Legal project. Work that is not your original creation is to be conspicuously marked as:

```
Submitted on behalf of a third-party: [named here]
```

The marking is one of several conditions in section 7. The work goes to Anthropic, PBC separately from any Contribution (your own original work), along with the complete details of its origin and of any license or other restriction you are personally aware of, such as related patents, trademarks, and license agreements.